# Worked example: reading an `events/list` response in MCP

A client has confirmed that an MCP server advertises the Events extension (SEP-3415, created 2026-10-05, Final; protocol revision `2026-07-28` and later). It now calls `events/list` to learn what can be watched. Params are optional, and the one param, `cursor`, is for pagination. An abridged response:

```jsonc
{
  "resultType": "complete",
  "events": [
    {
      "name": "incident.created",
      "description": "Fires when a new PagerDuty incident is created",
      "delivery": ["webhook", "push", "poll"],
      "inputSchema": {
        "type": "object",
        "properties": {
          "severity": { "type": "string", "enum": ["P1", "P2", "P3", "P4"] },
          "service": { "type": "string" },
        },
      },
      "payloadSchema": { "...": "..." },
    },
  ],
  "nextCursor": "...",
}
```

**`delivery`.** This type happens to offer all three delivery modes, but any non-empty subset is valid and no mode is mandatory. A client unable to use any listed mode could not subscribe. Here the client SDK picks one and runs the loop, and the model sees just the incidents that arrive.

**`inputSchema`.** The JSON Schema describes valid subscription arguments, in the same way that a tool's `inputSchema` describes its `arguments`. `severity` is a filter: passing `"P1"` narrows the stream. Arguments can also be transforms, which modify payloads, or other configuration that the server defines. A property MAY have an `x-mcp-header` annotation, as tool properties can, and that argument is then mirrored into an HTTP header.

**`payloadSchema`.** It is the JSON Schema for the `data` field of each delivered event.

**`_meta`.** The entry may include it, with the same semantics as on a Tool, Resource or Prompt. This one omits it.

**`nextCursor`.** Its presence means that more pages exist. Pagination works as it does for `tools/list`, so the client calls `events/list` again with that value as `cursor`.